Planning, building, securing and shipping software are the four jobs that one Claude Marketplace listing assigns to a single DevSecOps (development, security and operations) platform. Developers, security teams and platform teams are the users it names for that work. The product is GitLab, which its listing calls a unified platform and which carries the label "Powered by Claude" on the Claude Marketplace.